**Q: I use Claude Code in VS Code and subscribe to events from an MCP server. As I remember it, those subscriptions die after half an hour. Still the case?**

No longer. Claude Code 2.1.352 changed subscriptions to events from MCP servers so that they no longer end after 30 minutes in Remote Control, VS Code and Claude Desktop sessions. Your VS Code sessions are among the three kinds named, so the 30-minute cutoff you remember doesn't apply there from 2.1.352 on.

For background, subscribing to events from MCP servers arrived in Claude Code 2.1.349 as an opt-in beta on Pro, Max and Ultra.